**Where an MCP resource beats a tool**

A resource is the Model Context Protocol (MCP) primitive for data identified by a URI and loaded into context by the host. The reference on resources and prompts in the `build-mcp-server` skill (from the `mcp-server-dev` plugin in anthropics/claude-plugins-official) lists three situations in which it beats a tool. The first is large reference data, such as docs, schemas and configs, that Claude should be able to browse. The second is content that changes independently of the conversation, such as log files and live data. The third is anything where "Claude decides to fetch" is the wrong mental model.